**Q: What `max_tokens` for agentic coding on Claude Sonnet 5.5?**

Use 128,000, which is the model's maximum, and stream the response.

For other workloads, size `max_tokens` to hold the model's thinking plus the reply you expect. On Claude Sonnet 5.5, thinking counts toward that limit, and it counts even when the thinking content isn't returned to you. You can't judge the budget from the visible text alone. The common trap is reusing a limit that was chosen for a request without thinking: the thinking uses part of it, and the reply can be cut off before it finishes.